**Worked example: outlining an adverse witness**

Suppose an attorney runs `/deposition-prep`, a skill in the litigation-legal plugin of Anthropic's claude-for-legal repository, for a hypothetical adverse witness who wrote a document that helps the attorney's case. The skill's template arranges the questioning in five numbered sections: Background, a good-fact topic, a bad-fact topic, impeachment material and the pivot fact sequence. An exhibit list, marker discipline and notes for the attorney come afterward. This example follows three of the numbered sections.

*Section I.* Background uses closed questions to lock in uncontroversial facts. Because each question covers one fact, the witness's job title and reporting line would be two separate questions.

*Section II.* The helpful document belongs in the good-fact section, which has this shape:

```markdown
## II. [Good fact topic]

**Goal:** Establish [fact] for use at summary judgment / trial.

**Documents:**
- [Bates] — [description] — [why it matters]

**Questions:**
[The sequence. Each question closed. Build to the admission.]
```

The document is entered by its Bates number (the identifier used to cite it), a description and the reason it matters. The closed questions beneath it lead step by step to the admission.

*Section V.* The pivot fact sequence targets the thing the case turns on, and the template calls it the tightest section:

```markdown
## V. [Pivot fact sequence]

**Goal:** [The thing the case turns on]

[This is the tightest section. Every question is a yes/no. Every question establishes one fact. Build the box.]
```

That form matches this witness, since the skill prescribes tight, closed, leading questions when the posture is adverse.